**Exactly one conflicting field in an upgrade**

How many fields conflict, and which, decides the fix when Helm reports a conflict while upgrading self-hosted Claude Managed Agents. A report limited to the replica count, shown as `.spec.replicas`, arises because the last change to that count came from outside Helm. In that single-field case, repeating the command with the `--force-conflicts` flag is the remedy. This advice covers only the case where no other field conflicts.